**Q: After a customer links their Claude organization to my app, does all their usage get billed to them, or do I control it per call?**

You control it per request. With Linked billing, launched in beta on November 17, 2026, under the `user-profiles-billing-2026-10-01` beta header, the developer chose who pays by setting `billing_policy` on each request once the customer had linked their organization. The field applied to both `/v1/messages` and `/v1/chat/completions` requests.

The customer got controls too: in the Claude Console, they could set a spend cap for your app or unlink it. The feature works for customers whose organization pays Anthropic directly for API usage.